**Claude apps gateway: egress controls and the metadata server**

Claude apps gateway needs to reach the metadata server whenever it uses instance-metadata credentials, such as workload identity. If you add your own egress controls, meaning rules that restrict the gateway's outbound traffic, leave that route open in those deployments. This is separate from the gateway's server-side request forgery (SSRF) guard, which blocks cloud-metadata addresses for requests to your identity provider, your OTLP collectors and `provider: anthropic` upstreams.